**Which compaction, thread and tool error codes come back as 400?**

I'm building a lookup table of error codes for the beta Claude Messages API and want these three families grouped together.

**Answer:** All of the following are values of `error.details.error_code` with HTTP status 400.

Compaction errors: `compaction_block_ambiguous`, `compaction_block_misplaced`, `compaction_content_mismatch`, `compaction_incomplete_turn`, `compaction_nothing_to_summarize`, `compaction_signature_invalid`, `compaction_too_many_tool_references` and `compaction_tool_changes_mismatch`.

Thread errors: `thread_already_continued`, `thread_continue_in_flight`, `thread_fingerprint_mismatch` and `thread_unsupported_request`.

Tool errors: `available_tools_limit_exceeded`, `tool_name_conflict` and `tool_reference_unresolved`.

A prefix alone doesn't determine the status: `thread_not_found` is a 404 and `compaction_unavailable` is a 529. Other 400 codes exist outside these three families. On a streaming call, the status applies only when the API rejects the request before the stream starts.